"No diagnosis" and "no break" are separate conclusions when testing a preserved-thinking model such as Claude Fable 5.2. A Messages API conversation can lose thinking blocks to a history edit while the response offers no explanation: streaming can miss the explanation, or a partner cloud's proxy may not forward it. Record such a turn as undiagnosed and rely on a diff of consecutive requests to decide whether it broke. The signals whose absence proves nothing are the unpublished `anthropic-thinking-prefix-mismatch` header and the "why:" line of `drop_block_probe.py --stream`.